**`getPrompt()` gave me messages. Do they go straight into the request?**

*Node app, Anthropic TypeScript SDK, connected MCP client. The prompt already has a `messages` field, so I planned to forward it untouched.*

Convert it first. Those messages are Model Context Protocol (MCP) types, and the beta helper `mcpMessages()` turns them into Claude API types. Fetch the prompt by name, wrap its messages, and pass the result to `anthropic.beta.messages.create()`:

```typescript
import { mcpMessages } from "@anthropic-ai/sdk/helpers/beta/mcp";

const { messages } = await mcpClient.getPrompt({ name: "my-prompt" });
const response = await anthropic.beta.messages.create({
  model: "claude-opus-5-6",
  max_tokens: 1024,
  messages: mcpMessages(messages)
});
console.log(response.content);
```

Here `anthropic` is `new Anthropic()` and `mcpClient` is your connected MCP `Client`. If the prompt holds a value that the Claude API doesn't support, such as a resource link or an unsupported MIME type, `mcpMessages()` throws `UnsupportedMCPValueError`.